# Customer and Agent Tokens in Zoom Cobrowse Compared

A Zoom Cobrowse session has two kinds of participant, and neither is exempt from authentication. The partner-built Zoom plugin in Anthropic's knowledge-work-plugins repository states in its Cobrowse SDK authorization reference that customers and agents both require JWTs (signed authentication tokens), generated server-side.

## What differs

| | Customer | Agent |
|---|---|---|
| Who it is | User sharing their browser | Support staff viewing the session |
| `role_type` | 1 | 2 |
| Example `user_id` | `"customer_123"` | `"agent_456"` |
| Example `user_name` | `"John Customer"` | `"Support Agent"` |

The role is set by the `role_type` claim, while `user_id` and `user_name` describe the individual holding the token.

## What stays the same

In the plugin's JavaScript examples, both tokens use an identical set of claims. Each places the SDK Key in `app_key` and is signed with the SDK Secret using HS256. This is the customer version:

```javascript
const customerPayload = {
  user_id: "customer_123",
  app_key: "YOUR_SDK_KEY",
  role_type: 1,
  user_name: "John Customer",
  iat: Math.floor(Date.now() / 1000),
  exp: Math.floor(Date.now() / 1000) + 3600
};

const token = jwt.sign(customerPayload, SDK_SECRET, { algorithm: 'HS256' });
```

The agent example ends with the matching call, `jwt.sign(agentPayload, SDK_SECRET, { algorithm: 'HS256' })`.

Token lifetime is also shared. Both examples take the current time in seconds, `Math.floor(Date.now() / 1000)`, as the issued-at claim `iat`, and add 3600 seconds to that expression for the expiration claim `exp`. A customer token and an agent token built this way each expire one hour after they are issued.